A grayed-out "Allow for all tasks" option in Claude Cowork's approval dialog can surprise Team and Enterprise members whose organization-wide tool policies already permit the connector tool. The same members may notice that always-allow choices they saved for write tools are being ignored and that each task asks for approval. Both behaviors occur while **Allow "Always allow" for connector tools**, under **Permissions** in **Organization settings > Cowork**, is off, and they last until it's enabled.